An amateur astronomy club has two tools that draw on the same stored observing logs and sky photos. The question-and-answer bot calls the Messages API, and a newer planning agent runs on Managed Agents. The volunteer maintaining both wonders whether stored material is handed over the same way in each.

The uploads all go through the Claude Files API, which returns a `file_id` for each file, but usage differs by product.

In the Messages API, the `file_id` goes in a content block: `document` for a PDF or plain-text log, `image` for a sky photo, or `container_upload` to send a dataset to the code execution tool.

Managed Agents offers two routes. Files can be mounted in the session's sandbox, or a `user.message` event can refer to a `file_id`. The volunteer keeps content blocks in the bot and picks one of those two routes for the agent.